**Q: I was told never to edit the system prompt or tools mid-conversation. Doesn't that make it impossible to route a turn to a model that rejects system messages?**

Not on the Claude API. The rule comes from the prefix check in preserved thinking, which ties a thinking block to the `system`, `tools`, and messages before it. On the Claude API, that check skips models without preserved thinking and their blocks.

For a request to such a model, for example Claude Opus 4.7, you can safely leave out the `role: "system"` messages and adjust the top-level system prompt and tools. Keep those changes temporary. Back on a model that accepts system messages, send the full stored history with the original system prompt and tools, or the request can get a 400 error.